A hinge angle anywhere from 1 to 179 degrees is a valid half-open position to request when testing an app on a simulated iPhone Duo. For example, you could ask for a 120-degree angle, or simply name a pose: closed, half open, or open. The request goes to Claude in Claude Code Desktop, which folds the device displayed in the iOS Simulator pane, so you don't have to click the pane's pose buttons. The pane is a public beta for macOS, and the iPhone Duo needs at least Claude Desktop v4.29.0 and Xcode 27.1.